**Hi all! Building a little thread inspector and two things trip me up: `usage` sometimes isn't there, and I can't tell which threads came from a workflow. Help?**

Both have simple answers. On a Claude Managed Agents (beta) `SessionThread`, `stats` and `usage` are optional, so your inspector has to cope with their absence. They sit alongside `id`, `status`, `agent`, `parent_thread_id`, `workflow_run_id` and `archived_at`.

For the second question, check `workflow_run_id`. It is null on every thread except those belonging to a dynamic workflow run, which is a run the agent starts to handle work with many pieces. A non-null value tells you the thread is part of a run, and grouping on it collects each run's threads together.